"Search Jira for open bugs" names the service outright, while "what's blocking the release?" only implies it. With a Jira server attached, `claude-fable-5-2`, like other supported models, can call a Jira tool for either request, because each one maps to what a tool is described as doing. This matching of request to described capability, explicit or implicit, governs tool calls on Model Context Protocol (MCP) servers connected through the Messages API's MCP connector (beta).